The **Beta** badge on an MCP tunnel's page in claude.ai sends you to the research preview tunnel response after a credential leak, but it doesn't select the steps. For a research preview tunnel, go by the banner or token on the page. The banner "This is a beta tunnel" has one procedure. The message "Use connect tokens for this tunnel" and a **Beta token** share another.